Anthropic webhooks are workspace-scoped. An endpoint registered in the Console receives events only for sessions in that same workspace. As Anthropic's Slack × Claude Managed Agents quickstart warns, credentials from workspace A combined with an endpoint registered in workspace B produce zero deliveries, silently. The workspace picker on the Webhooks page has to match the Workspace column on the API key, or the workspace that `ant auth login` signed you into.